**Troubleshooting: Claude prompt caching appears to do nothing**

*Symptom.* A request includes a cache breakpoint (a block with `"cache_control": {"type": "ephemeral"}`), the call succeeds, and follow-up requests do not seem to reuse any cached work.

*First check: the usage counters.* Open the `usage` data in the response and read `cache_creation_input_tokens` and `cache_read_input_tokens`. A value of 0 in both is the sign of content that is too short to cache. Claude handles such a request without caching and raises no error, so look to these two numbers for the answer.

*Cause A: below the minimum length.* The threshold depends on the model. Claude Haiku 4.5 needs at least 4,096 tokens. Measure the sum of every message and block being cached, since the limit does not apply block by block. Several modest blocks that together reach 4,096 tokens qualify on Claude Haiku 4.5, while a lone greeting such as "Hi there!" is far too short.

*Cause B: the content changed.* A breakpoint stores the work for everything up to its position. The follow-up request gets a cache read only if all content up to and including that breakpoint is identical to what was sent before. Compare the two requests and look for any edit ahead of the marker or in the marked block itself. If a part varies between calls, place the breakpoint before it.

*Cause C: the cache expired.* According to Claude Academy's course on Claude with Google Cloud's Vertex AI, the cache lives for 5 minutes. Caching pays off only for content sent again and again, which real applications do very often. When testing, send the follow-up request inside that window.